**After running /new-sdk-app from the Agent SDK Dev plugin, I still have to install the SDK myself, right?**

No. The `/new-sdk-app` command installs the latest version of the Claude Agent SDK automatically. It is the interactive project creation command of the Agent SDK Dev plugin, and installation is one of four things it does. The command guides you through setup, installs the SDK, configures the project's environment files, and creates working examples. Those examples are tailored to your use case, so the new TypeScript or Python project starts with working code suited to what you are building.